# How to check a vault's MCP OAuth credential on the Claude API

A vault in Claude Managed Agents can hold an OAuth credential for an MCP server. To learn whether that credential works right now, call the beta endpoint `POST /v1/vaults/{vault_id}/credentials/{credential_id}/mcp_oauth_validate`, which probes the credential live against the MCP server configured for it.

**Step 1: collect two identifiers.** `vault_id` names the vault that contains the credential, and `credential_id` names the credential to test. Both go in the path.

**Step 2: send an empty POST with the Managed Agents beta header.**

```bash
curl https://api.anthropic.com/v1/vaults/$VAULT_ID/credentials/$CREDENTIAL_ID/mcp_oauth_validate \
    -X POST \
    -H 'Content-Length: 0' \
    -H 'anthropic-version: 2026-10-21' \
    -H 'anthropic-beta: managed-agents-2026-04-01' \
    -H "Authorization: Bearer $ANTHROPIC_API_KEY"
```

**Step 3: read the result.** The reply is a `BetaManagedAgentsCredentialValidation` object. A working credential produces a 200 response like this one:

```json
{
  "credential_id": "vcrd_011CZkZEMt8gZan2iYPQfSkw",
  "has_refresh_token": true,
  "mcp_probe": null,
  "refresh": null,
  "status": "valid",
  "type": "vault_credential_validation",
  "validated_at": "2026-03-15T10:00:00Z",
  "vault_id": "vlt_011CZkZDLs7fYzm1hXNPeRjv"
}
```

**Step 4: start with `status`.** This field is the overall verdict and takes one of three values: `"valid"`, `"invalid"` or `"unknown"`. Here it is `"valid"`, so the credential authenticated successfully against its MCP server.

The remaining fields add context. `type` is always `"vault_credential_validation"`. `credential_id` and `vault_id` identify what was tested, `has_refresh_token` reports whether a refresh token is configured, and `validated_at` gives the date-time at which the probe ran. `mcp_probe` and `refresh` carry details about a failed probe step and a refresh attempt, and both are `null` in this response.